A law librarian is asked by her school's clinic to look over the statute and rule numbers in a deadline reference that its AI tool relies on. She wants to know how far those citations can be trusted before a student leans on one.

The reference is the California plausibility-band file of Anthropic's legal-clinic plugin (Claude for Law School Clinics), which lists rough date ranges with a governing rule beside each. The file answers her question directly. Every citation in it carries this status:

```
[model knowledge — verify]
```

That holds unless the supervisor has replaced the citation with a connector-retrieved or user-provided source. An entry such as CCP § 337 for written contracts therefore needs checking until the supervisor has swapped in such a source. The librarian can supply sources, and the supervisor makes the replacement.